**Getting a laptop prototype in front of claude.ai**

Hannah is prototyping an MCP server for garden planning on her laptop. Its hostname resolves to `10.0.0.14`, and claude.ai answers every connection attempt with "Couldn't reach the MCP server." She has tried renaming the host and re-adding the connector, with no effect.

Renaming cannot help while the address stays private. claude.ai connectors reach servers over the public internet from Anthropic's infrastructure, and Claude rejects a hostname if any of its addresses is not globally routable. The fix is to expose the server through a publicly routable endpoint. The usual choices are:

- a cloud host with a public IP
- a public reverse proxy
- a tunnel

For a server on a laptop, Anthropic's guide to testing a local server describes the recommended tunnel setup. Afterward, Hannah can confirm from outside her network that the new hostname returns only globally routable addresses.